**Claude's thinking feature: the model-specific parts**

Claude's thinking feature on the Claude API is not specified uniformly, and four of its parts are defined model by model:

- What the model does with each value of the `thinking` field.
- Which earlier thinking blocks the model keeps.
- Whether the model writes progress updates.
- Whether the model supports extended thinking.

An answer found for one model on any of these points applies to that model and has to be looked up again for another.